`auto`, despite its name, is a Claude Managed Agents permission policy (beta `managed-agents-2026-04-01`) under which a tool call can still pause and wait for approval. It is written `"permission_policy": {"type": "auto"}`. A paused call gets an answer, and two rules govern that answer. If nobody is watching the run, the answer is `deny`. Replying `allow` to every paused call is never the right handling.